An API key from tavily.com is required for one of the Claude Code plugins in the Claude marketplace, and installing that plugin is only part of getting started. Once installation is done, the user has to authenticate with the command-line interface behind its web search and research skills, the Tavily CLI. These requirements apply to the Tavily plugin, and the key it needs is a Tavily API key.